**Removing Claude Science from macOS**

The closed Claude Science desktop app comes off a Mac in three steps. Control-click its Dock icon and choose **Quit**, and run `claude-science stop` too if it was started with `claude-science serve`. Move **Claude Science** from **Applications** (or the Applications folder in your home folder) to the Trash. Then remove the Terminal command:

```bash
rm ~/.local/bin/claude-science
```

For the data, add your work at claude.ai/move-claude-science first, then delete `~/.claude-science`. If the app opened in its own window, delete `~/Library/Application Support/Claude Science` as well. The app can't be downloaded again.